**I'm new to Claude and on the Pro plan. I want it to read my Hotmail, but when I set up Microsoft 365 I never saw a choice for a personal account. Where is it?**

There are two things to check. First, make sure you're using Claude on the web when you connect. Second, Microsoft 365 may already be connected, so look for it among your connectors at https://claude.ai/customize/connectors/yours.

This advice applies on Free, Pro, Max, and Ultra plans, where the Microsoft 365 connector accepts a personal Microsoft account (Outlook.com, Hotmail, Live, or MSN) and connects Outlook and OneDrive without an administrator. It doesn't apply on Team and Enterprise plans, which support work or school accounts only.